A drone survey firm hosts its flight-log server on an address block that isn't one of the standard private ones. To let Claude reach it, a developer drafts a list with a single entry: that block. Two other servers, on ordinary private addresses, are already connected.

That draft would leave those two outside the allowed ranges. The proxy of a Claude Enterprise MCP (Model Context Protocol) tunnel allows the RFC 1918 private ranges by default, and `upstream.allowed_ips` replaces that default instead of extending it.

The list needs two things:

- the narrowest range that covers the flight-log server
- the ranges that the other servers use

Set it under `gateway.config` in chart values, or in `config/mcp-proxy.yaml` on Docker Compose, with `allowed_ips` nested inside any existing `upstream` key. Then apply the change to the running tunnel stack.